# Worked example: tracing one Claude Code session through auto mode

A developer runs Claude Code in auto mode, where a classifier model reviews actions in their place. Each action meets four steps in order, and the first match wins: rules resolve it, local reads and edits are auto-approved, most other actions go to the classifier, and a block sends Claude the reason. The first three steps all have exceptions.

1. **Claude edits a source file in the working directory.** No rule matches and the path isn't protected, so step 2 approves it. With server-side classifier review, the edit would wait for that review and be blocked if flagged, as would a read-only shell command.
2. **Claude writes to a file in the project that is a symlink to a location outside it.** The symlink check resolves the destination, and the developer is prompted.
3. **Claude reads from a network path.** A prompt appears, with or without a matching allow rule.
4. **Claude calls an MCP tool marked `requiresUserInteraction`.** An allow rule matches, but the developer is prompted directly. A connector tool their organization set to `ask` behaves the same way in sessions where that setting reaches Claude Code.
5. **Claude makes the first file transfer from the computer to a connector.** The classifier allows it, yet a permission prompt still appears, and an allow rule wouldn't have prevented it. Google Drive, Gmail, and Microsoft 365 are exempt from this first-transfer prompt.
6. **Claude takes a Claude in Chrome browser action that an allow rule matches.** The classifier can review it anyway. That also holds in Manual, `acceptEdits`, and `dontAsk` modes.

Had Claude written to a protected path, the classifier would have reviewed the write even with an allow rule in place.